So that ops can follow up on late orders, the weekly StockPilot inventory report flags every open purchase order that has been outstanding longer than its supplier's `lead_time_days`. Such an order is labelled aging and shown with its supplier and the number of days overdue. Only the weekly report includes this comparison, which the weekly-report skill in Anthropic's anthropics/cwc-workshops repository calls the aging-PO check.